After a dozen database lookups, a sports-statistics bot on Claude Mythos 5.1 needs one final request in which Claude writes the match recap and calls nothing further. The developer's shortcut is to send an empty tool list for that call.

Claude Mythos 5.1 is a model with preserved thinking, and `tools` comes before all the thinking in the conversation. Removing tools from it, other than deferred ones, makes that thinking invalid, which can cost a 400 error from the prefix check.

The Claude API has a per-request switch for this. The bot keeps `tools` exactly as it was and sets `tool_choice` on the recap request:

```json
{
  "tool_choice": {"type": "none"}
}
```

Tools are off for that one request, and the definitions in `tools` remain in place for follow-up questions that need another lookup.